Priya manages a small property rental office and has no programming background. She uses Claude for drafting letters and wonders whether there is an add-on that would let her set up automated routines just by talking through what she wants, without learning to code.

One option is CodeWords, a plugin listed in the Claude marketplace at claude.com/marketplace/plugins/codewords. Its tagline is "Build AI agents and automations by chatting," which matches her question: the starting point is a conversation. To get it, Priya opens the CodeWords listing and uses the "Add to Claude" link, which opens in a new tab. The listing describes CodeWords as a way to build, deploy, and run automation workflows and websites directly from conversation, and it names the tools that the plugin provides.